# Code review: links in an HTML file previewed in Claude Desktop

Claude wrote this HTML file during a Cowork task, and it sits in a folder on the user's computer. The review covers what happens when the user clicks its links in the preview of the latest version of Claude Desktop.

```html
<a href="https://example.com/report">Report</a>

<a id="archive" href="#">Archive</a>
<script>
  const link = document.getElementById("archive");
  link.addEventListener("click", () => {
    link.href = "https://example.com/" + ["archive", "2024"].join("/");
  });
</script>
```

**Report: fine.** The address is written in the file's text. Clicking a link to a website makes Claude Desktop open the site in the browser.

**Archive: needs a change.** The script assembles the address at click time, so the full address never appears in the file. For a file in a folder on your computer, a link does nothing when the file's text lacks its address. Write it out instead:

```html
<a href="https://example.com/archive/2024">Archive</a>
```

**Expect a confirmation on some links.** A very long address, or one that leads to a Claude page, are examples of links for which Claude Desktop displays the full address first. **Open link** opens the website, and **Cancel** keeps you in the file. These click rules also hold when an organization deploys Claude Desktop with its own model provider.

**Keep this apart from the web fetch prompt.** That prompt, which not every account has, concerns pages that Claude itself fetches in a task on your computer. It also shows the full address, which you should check because an address can carry task information to the site. If the site redirects Claude elsewhere, Claude doesn't ask a second time.